**Q: MDM-managed fleet, bootstrap endpoint is live. What goes in the profile so Claude Desktop finds it?**

Deploy an MDM profile that sets `bootstrapUrl`. That key points Claude Desktop at your bootstrap server, the HTTPS endpoint you host that returns each user's configuration as JSON. If you use a separate identity provider, the profile also needs `bootstrapOidc`.

One caution applies to this path. A user who signs in to an organization that uses the Enterprise Admin Console can move the device to that organization's configuration, unless the same profile restricts the device to Claude Desktop on 3P. After deploying, open the app on a test device and sign in if it asks.